`/legal-clinic:customize`, from Anthropic's legal-clinic plugin for law school clinics, begins by reading the clinic profile at this path:

```
~/.claude/plugins/config/claude-for-legal/legal-clinic/CLAUDE.md
```

If that config does not exist, or if it still contains `[PLACEHOLDER]` values, the skill instructs Claude to redirect the user with this message: "You haven't run setup yet. Run `/legal-clinic:cold-start-interview` first — customize is for adjusting a profile you already have."